`change.md` supplies part of what an extra hillclimb results page shows for each round. The file describes the change made in a round of an eval hillclimb, the step-by-step improvement of a Claude app against an eval set. The page, a static HTML file built beyond `report.html`, displays the first line of that round's `change.md` together with the round's diff, and it does so for every round.